Dynamic filtering, response inclusion and cache bypass for Claude's web tools call for a deployment hosted on Anthropic when you work in Microsoft Foundry. Newer web search and web fetch versions, sent to a deployment hosted on Azure, fail with `400 Bad Request` by design. Azure hosting accepts just the basic pair: `web_search_20250305` for search and `web_fetch_20250910` for fetch.